**Q: I've always started a new Claude chat every so often, because long conversations eventually die with a length error. Is that habit still necessary?**

Usually not, provided you're on a paid Claude plan and have code execution enabled. Under those two conditions, Claude manages long conversations automatically: when a chat approaches its context limits, Claude summarizes the earlier messages. As a result, most such users rarely run into length limit errors during normal use. The error hasn't disappeared entirely, though. It can still show up in rare cases, for example when your very first message is extremely large, and starting a new conversation remains one of the remedies when it does.